Ownership of the API key is the thing to check when a file transfer to or from the Claude API fails as "not found" inside a sandbox. In Claude Managed Agents, which is in beta, code in a `limited` cloud sandbox can get this result on an upload or a download, with a message that gives no reason. A key owned by another organization means the call should be made outside the sandbox. The status code for this case is 404, unlike the 400 and 403 restriction errors.